To have Amazon Bedrock refuse models that would store requests or responses in an AWS account with zero data retention (ZDR) for your customers, change the account's retention mode to `none`. The change is repeated in every region you use and doesn't belong in accounts without ZDR, or in accounts or projects serving Claude Fable. A model check precedes it. AWS's data retention guide gives the request under "Check a model's effective mode and allowed modes", and `bedrock-mantle` is the sole endpoint that offers it.